`workspace_uuid` is an example of a field served on Access Transparency events that no leaf version includes. In the beta transparency log of Anthropic's Compliance API, a leaf is the serialized log entry for an event, and a leaf version determines which fields it includes. Served fields outside every leaf version are not covered by the log's proofs. A field added to events later is covered only once a leaf version includes it.